**Duplicate and catch-up runs after moving devices**

A task that fires shortly after the app opens on a new device, or one that fires on two machines, has an explanation in how a data copy treats scheduling. The early run is a one-time execution of a scheduled task that recently missed a run. The double run happens when the old device remains in use with its tasks still enabled. In Claude Desktop on third-party (3P), the way to avoid the duplicates is to switch off the scheduled tasks on the old device or take it out of service.